**Looking through the threads of my Claude Managed Agents session, I see delegates I never created. Where did they come from, and how do I stop it?**

One source is `subagents.inline_agents`. On the `multiagent_20261001` type in Claude Managed Agents (beta; not on Amazon Bedrock), it defaults to `{"type": "enabled"}`, which lets the agent delegate to agents it defines itself as well as to its roster, the list in `subagents.predefined_agents`. To limit delegation to the roster:

```text
subagents: {
  "type": "enabled",
  "inline_agents": {"type": "disabled"},
  "predefined_agents": [...]
}
```

With it disabled, the roster needs at least one agent, or the request is a 400. Workflow runs have their own switch, `workflows.inline_agents`, also enabled by default.